# Troubleshooting: a pull request merged with no human review under Claude Approvals

**Symptom:** A repository uses Claude Approvals, the GitHub pull request check in public beta for Team and Enterprise plans, yet a change reached the branch without a person reviewing it. This happens when the policy in `.claude/approvals.yml` or the GitHub rules allow it. The four causes below are examples and don't cover every case.

**The check was optional or the policy wasn't enforced.** The **Claude Approvals** check blocks a merge only when two things hold: it is a required check in GitHub, and the policy is enforced. Fix whichever one is missing.

**The `seats` field was `1` or `0`.** This field sets how many people a rule asks for. An author can satisfy `seats: 1` alone. Under `seats: 0`, no human review is needed at all, whether a person or a bot wrote the pull request. To require someone other than the authors, add a policy rule that excludes authors.

**GitHub counted Claude's approval.** When a GitHub branch rule requires one approval, Claude's approving review can be that one. To stop Approvals from posting the review, add an unconditional `claude: comments` rule to an enforced root policy file. Write the rule for every path and set `nested: inherit` on it. A parent policy file can still bypass that rule with `nested: bypass`, so look for that setting too.

**A rule had `claude: approves`.** That setting lets Claude approve a change that hasn't been reviewed. To get a review first, change the policy so that Claude approves only when Code Review passes.